**When a plugin eval case doesn't find its plugin**

By default, a case run by `claude plugin eval` in Claude Code (v2.1.269 or later) tests the nearest plugin that encloses it. When this auto-detection misses your plugin, point the case at the plugin directory yourself, using a path written relative to the case directory rather than to the plugin root. For a case at `evals/<case>/`, two levels up is the plugin directory. The setting that takes this path is the `plugins` field, written as `plugins: ["../.."]`.